**We run a DLP pipeline over Claude artifacts. Do we really have to download every one just to hash it and spot duplicates?**

You don't. The Claude API compliance endpoint `GET /v1/compliance/apps/artifacts/{artifact_version_id}` already returns two values suited to this job: `md5` and `size_bytes`. Both are calculated over the UTF-8 encoding of the artifact text, the same text the sibling `/content` endpoint serves. A DLP consumer can therefore dedupe artifact versions, or match their hashes against known ones, from metadata alone. If you compute comparison hashes on your side, encode your text as UTF-8 first so the values line up, and fetch from `/content` only when you need to read the artifact.